Push access to the plugin's repository is something Anthropic's directory verifies when a developer submits a plugin. The developer portal runs that check against the GitHub account connected on claude.ai, which is why connecting GitHub comes before the submission. Besides the connected account, the developer needs the plugin stored in a github.com repository, along with a plan and role that are allowed to submit to the directory.